**Which model and effort will new threads use?**

Before a first batch of tasks goes out in Claude Code Projects, it's worth confirming the model that newly started threads will run on and their effort. A thread is the session Claude launches for each task in a project. Both values are found in one place: open **Project settings > General** and look at the **Threads** setting. The Projects feature is in public beta and covers the Pro, Max, Ultra, Team, and Enterprise plans.